**Programs started by a console helper script in Claude Code**

A program launched from inside a helper script goes unexamined by Claude Code in the terminal, and so does any code that the interpreter pulls in from folders belonging to the developer. A script can therefore pass inspection regardless of what those programs or that loaded code contain. This limit applies to the pre-run checks that Claude Code makes, when managed from the Enterprise Admin Console, on the **Helper script** from the **Connection** page and the **OTLP headers helper script** from the **Telemetry & updates** page.